Yuki, a mobile developer, finished connecting Claude Code to her company's Google Cloud project, yet her request comes back as "model not found" with a 404 error.

On Google Cloud's Agent Platform (Claude Models on Google Cloud, Google managed), she checks the following in order. First, she confirms that the model is enabled in Model Garden, the part of the Google Cloud console where each model has its own card. Next, she verifies that the model is available in the location she specified, since a model can be missing from a location. Her region is `global`, so she looks in Model Garden under "Supported features" to see that her models support global endpoints.

Running `/status` in Claude Code shows her the region and the resolved model to check. If the model isn't enabled, whoever clicks Enable needs the role `roles/consumerprocurement.entitlementManager`.